# Design note: an OpenTelemetry collector for Claude Code with Entra ID sign-in

**Setup.** An organization manages Claude Code in the terminal from the Enterprise Admin Console. Developers use in-app Entra ID sign-in on Claude Code 2.1.345 or later, and the team wants Claude Code's OpenTelemetry data in its own collector.

**Path of the telemetry.** Once the admin fills in **OTLP endpoint**, Claude Code sends OpenTelemetry data straight from each developer's computer to the collector. Anthropic is not a relay on this path.

**Path of the model requests.** These also start at the developer's terminal. While the terminal uses the console's connection, the requests and their content go to the provider or gateway, or to the provider's base URL if the admin set one. The exchange with Anthropic for the sign-in and the console settings is separate from them.

**Where the access token comes from.** Claude Code contacts Microsoft at `login.microsoftonline.com`. It sends the **Entra ID tenant ID**, the **Entra ID client ID**, the authorization code or device code, and the refresh token. Microsoft returns an access token for Azure AI services.

**Where the access token goes.** Model requests are signed with this token, so the cloud provider receives it, or the provider's base URL does if one is set. The **Collector authentication** field can add a recipient: with **Reuse the inference credential** selected, Claude Code sends the same access token to the collector. The access token from in-app Workforce Identity sign-in follows the same rules.

**Decision.** With **Reuse the inference credential**, the collector receives a token that signs model requests. Use the option only for a collector that the organization operates.